**Q: Two of my papers cover the same subject, but Claude's literature map put them in opposing groups. Isn't that a sorting error?**

Not by itself. When you ask Claude who agrees with whom, it clusters papers by argument, so the map it draws in the conversation is a picture of the debate and not a keyword tree. Sharing a subject doesn't mean sharing a claim. Two papers on the same topic can sit in opposite camps, and that split is what you want an argument map to reveal. The clusters are still Claude's interpretation, though. If you think the two papers really do make the same argument, tell Claude where you would draw the boundary and it redraws the map.